Acknowledging a slow tool call now and reporting its outcome minutes later takes two answers to one call on the Claude Messages API. Both answers are `tool_result` blocks that share a `tool_use_id`. The first goes out immediately and includes `status: "running"`, the marker that makes the call async. The later block below has no such status, so it ends the call. This two-step pattern is the async tools feature, which also requires the wait tool in `tools`.

```json
{ "type": "tool_result", "tool_use_id": "toolu_01", "content": "227 passed, 1 failed: test_login" }
```